**Three leftovers after replacing a previously used bucket**

A bucket, a key, and a set of roles remain in place from your first Terraform apply when you have to replace a Google Cloud Storage bucket during Enterprise Frontier Safeguards (beta) customer-owned storage setup. The replacement starts with deleting the storage destination (Anthropic's record of the bucket), and continues by creating and testing again under a different bucket name in a new, empty folder. What prompts it is **Test setup**, or the External Storage activate request, saying that another organization has used this bucket.